**Case study: a platform team inherits a second organization**

After a merger, Tomás's team administers two Anthropic organizations: one in the Claude Console (`platform.claude.com`) and one in Claude Enterprise (`claude.ai`). He sorts the week's requests by credential.

*Monday: membership sync for the Enterprise organization.* This takes an Enterprise Admin API key, which reaches only what its scopes allow. The Console credentials, a Console Admin API key or a token with the `org:admin` scope, are for the Console organization, where they reach everything in it.

*Tuesday: Tomás adjusts Console workspaces by hand from his terminal.* A person at a terminal fits the `org:admin` token. The same choice will apply to the team's deployment job, because the platform it runs on has an identity provider.

*Wednesday: a monitoring appliance that accepts only a key.* Here a Console Admin API key is the match, as it would be for an automated job with no identity provider. It is a stored secret belonging to the organization, not to Tomás. With it, the appliance can read the organization's rate limits through the Rate Limits API and pull productivity reports from the Claude Code Analytics API. The key also lets it set workspace limits and read the IP allowlist through beta endpoints, even though nobody asked for those abilities.

*Thursday: one check before creating Wednesday's key.* The Safety Cases API is currently available to the Console organization. A key created under that condition can read and respond to the organization's Safety Cases, with no option to exclude the access. Tomás therefore restricts who can create and hold the key to himself and one other admin.